The compliance report of the entity-compliance skill, in the corporate-legal plugin of `anthropics/claude-for-legal`, sorts filings into six groups. OVERDUE lists items with the date each was due. DUE WITHIN [N] DAYS shows upcoming items with the due date and registered agent. RECENTLY FILED covers the last 90 days. UNKNOWN STATUS holds items with no information, to be confirmed with the registered agent. AGENT-MANAGED and GOOD STANDING close the report.